**A helper function that makes every retrieved passage citable in Go**

Because the citation setting sits on the individual search result block of a Claude API request, a Go program that converts retrieval hits can set it in the function that builds each block. The Anthropic Go SDK expresses the "on" value by wrapping `true` in `anthropic.Bool`. That wrapped value goes into `Enabled` on `anthropic.CitationsConfigParam`, which in turn fills the block's `Citations` field.

```go
func citable(source, title, text string) anthropic.ContentBlockParamUnion {
    return anthropic.ContentBlockParamUnion{OfSearchResult: &anthropic.SearchResultBlockParam{
        Source:    source,
        Title:     title,
        Content:   []anthropic.TextBlockParam{{Text: text}},
        Citations: anthropic.CitationsConfigParam{Enabled: anthropic.Bool(true)},
    }}
}
```